A developer inherits a customer-support assistant that sends the same long policy text to the Claude API on every call. A colleague remembers someone having "fixed the repeated cost" earlier, but nobody can say whether the fix exists or works.

The relevant feature is prompt caching, and assessing it takes two checks. First, he searches the request-building code for `cache_control` breakpoints, the markers that requests use for caching. Second, he looks at what the usage numbers show in practice: `cache_read_input_tokens` counts tokens read from the cache, and `cache_creation_input_tokens` counts tokens written to it.

The code shows what was intended, and the two fields show what happens on real traffic. If the application logs `response.usage` per request, a representative day of logs gives the cache hit rate at zero API cost. If it doesn't, adding that logging is a worthwhile change itself.